A bioinformatics developer working in Claude Code wants clinical study data at hand while he codes. He can search trials from Claude, but his Claude Code session is signed in to a different account and shows nothing of the kind.

The ClinicalTrials.gov connector, which gives Claude access to the NIH/NLM trial registry, reaches Claude Code through the Claude account:

1. Connect ClinicalTrials.gov in Claude first. An individual user goes to Settings > Connectors, finds "ClinicalTrials.gov" and clicks "Connect".
2. Sign in to Claude Code with the same Claude account, running `/login` to switch accounts, then restart Claude Code.
3. Run `/mcp` and check that the connector appears in the claude.ai section of the list.

If the connector isn't shown there, he selects Show unused connectors at the end of the claude.ai section.